Classifiers that Anthropic hopes to launch later can be tested for robustness before they go live. Anthropic does this from time to time through targeted programs aimed at those future classifiers. Such targeted programs are run only occasionally, and they take place within the larger Model Safety Bug Bounty Program, the ongoing HackerOne program in which accepted participants search for universal biological jailbreaks of the Constitutional Classifiers system.